# Generative AI and How Large Language Models Like Claude Are Built

Generative AI is artificial intelligence that produces new content. This separates it from other types of AI, which analyze data that already exists. Claude belongs to the generative category. It is a large language model, often shortened to LLM, and when a business owner asks it for an explanation or a draft, it writes something new in response.

## What made modern LLMs possible

Three developments came together to make modern large language models such as Claude possible:

1. **The transformer architecture**, which is the model design behind modern LLMs.
2. **Vast training data** for the models to learn from.
3. **Massive compute**, meaning a very large amount of computing power.

## How an LLM is trained

Training happens in two stages, and each stage has its own purpose.

The first stage is **pre-training**. During pre-training, the model learns patterns from billions of examples.

The second stage is **fine-tuning**. During fine-tuning, the model learns to follow instructions helpfully.

A simple way to keep the two apart is to ask what each one teaches. Pre-training teaches patterns, and fine-tuning teaches the model how to respond usefully when a person asks for something.

## Review

- Generative AI creates content, while other AI types analyze existing data.
- The three enabling developments are the transformer architecture, vast training data, and massive compute.
- The order of training is pre-training first and fine-tuning second.